Two years of usage logs sit in the database of Owen's recipe-costing app for restaurants, and nobody has worked out what they show or how to act on them. For Scale-stage startups, Anthropic's Founder's Playbook for AI-native startups says Claude can help in three ways. It can audit whatever user interaction data the company has collected. It can identify the highest-signal behavioral patterns within that data. It can also design the feedback loop that turns ongoing usage into systematic model improvement. The playbook's reason for doing this is that improvements compound: a more useful product draws more usage, which creates more feedback for the next improvement. Owen's first step is the audit, since the patterns come from the data already gathered.